**Q: A customer says hello and asks when we're open. What does the Claude car insurance example give the model for that kind of opener?**

That falls under the "Greeting and general guidance" task, which has its own Python constant in `config.py`. Shortened, with the about blurb cut, it looks like this:

```python
STATIC_GREETINGS_AND_GENERAL = """
<static_context>
Acme Auto Insurance: Your Trusted Companion on the Road

Acme Insurance offers the following products:
- Car insurance
- Electric car insurance
- Two-wheeler insurance

Business hours: Monday-Friday, 9 AM - 5 PM EST
Customer service number: 1-800-123-4567
</static_context>
"""
```

The full block also carries an about blurb describing the company. Because each task's prompt part is written separately, debugging gets easier: if greetings go wrong, you can quickly adjust this one constant without reworking the overall prompt.